**Cooking from an answer without losing the place**

Tom asks for a lentil soup recipe and expects a long block of text that he will have to scroll through with wet hands, hunting for the step he was on.

Claude can respond to everyday requests like this with a card, a ready-made answer. A recipe card comes with a step-by-step cooking mode, which suits someone standing at the stove. Tom gets there by asking in plain language for the thing he needs, a recipe he can cook from.

Cards cover other everyday asks as well. They can show the weather before he walks to the market, put places on a map, or hold a draft that he can send from his email. Apps that he connects to Claude can supply cards of their own too.